`agent-overview.html` is the spec-sheet page of Anthropic's launch-your-agent skill, a static view of every Claude Managed Agents primitive that the planned agent uses. The skill has Claude generate the page and open it immediately once the founder approves the brief, the read-back of the design that closes the interview. The build sheet and the other files are emitted only afterwards, and the open page gives the founder something to look at during that work.